**Why the developer can't make that key**

A wedding-planning app already calls the Claude API to draft seating suggestions. Its developer now wants a script that manages the organization itself when teammates join or leave. She plans to reuse the app's key, then considers making a more powerful key herself, but her organization role is developer.

A Claude Console organization has two kinds of key with separate jobs. Developer API keys call Claude, in one workspace or in several (a workspace is a subdivision of the organization where requests run). Console Admin API keys manage the whole organization, and only admins create them.

The seating feature keeps its Developer API key. For the management script, she asks someone with the admin role to create a Console Admin API key.